**Steps before trusting an Azure key vault with agent credentials**

Don't depend on an Azure key vault for self-hosted Claude Managed Agents until `cma-server validate-store`, the secret manager check, has run against that key vault. The check comes after access is in place. Authentication goes through Microsoft Entra ID, as for Microsoft Foundry, and permission comes from a custom role assigned on the key vault to the server's identity. The role is created from a file in the archive once its `SUBSCRIPTION_ID` placeholder is replaced: `iam/azure-key-vault-role.json`.